Gate 3, the estimator's approval of a line's operation list and tolerance reading, is required by the quote-build skill in Claude for Manufacturing even for a line with no geometry estimate in Chain 1. When `rfq-to-quote` is running or an intake form was loaded, and no Gate 3 entry names the line at its revision, Claude shows both items and stops for the estimator's yes, computing no hours or price for that line in that turn. The yes goes into `gates_passed`, under the routing's revision if the line has none. Agreeing to bid is a different yes, and a price counter on a released quote does not ask again.